Auditing an old price experiment, the developer of a camping-gear rental chatbot needs Claude token and dollar history from November 2025 through this spring. No single report on Claude Platform covers that whole stretch best, so the export is split by date.

For the recent part, the beta Usage and Cost Analytics API fits: `GET /v1/organizations/analytics/usage` for token and request counts and `GET /v1/organizations/analytics/cost` for USD. Its `starting_at` must fall on or after 2026-01-01 and inside the last 456 days.

November and December 2025 lie before that floor. They come from the legacy Admin API reports, `GET /v1/organizations/usage_report/messages` and `GET /v1/organizations/cost_report`, which have no earliest date and also serve anything more than 456 days old. The company's Console organization has both. They are still supported but absent from the SDKs, so the developer calls them with raw HTTP.